**The `??` operator in `get_alerts`**

The `??` operator supplies fallback values in the `get_alerts` tool of the example Model Context Protocol (MCP) weather server for the TypeScript MCP SDK 2.0.0 or higher. It catches the nulls that the National Weather Service API sends for alert fields. The API does not omit these fields, so a default that applies only to missing keys would not fire.

```typescript
event: feature.properties.event ?? "Unknown",
area: feature.properties.areaDesc ?? "Unknown",
severity: feature.properties.severity ?? "Unknown",
```

Here `feature` is one item of the `features` array in the API's alerts response.